**The "mime type '...' is not allowed" error**

This error appears when Claude's Microsoft 365 connector tries to open a SharePoint or OneDrive file whose format it doesn't support:

```
mime type '...' is not allowed
```

Such files still show up in search results because they're ordinary files in your libraries, but Claude can't read their contents. The formats that do open are Word, Excel, PowerPoint, PDF, and the plain-text types .txt, .md, .csv, .tsv, .json, .xml, .html, .htm, and .log.